**Joint review through Include your connectors**

In the Claude Console, **Include your connectors** might show up in the dialog box for publishing an OAuth app that uses signing in with Claude, a beta service. It attaches connectors to the app's review. Once Anthropic approves the app, it can immediately turn on the **Continue with Claude** dialog box that people see in Claude when they add your connector. Choose this option only if your product's Claude sign-in button can be visible to all visitors by that moment.